**Q: Is the cluster support in Claude's Domino Data Lab plugin just for Spark? We're weighing Ray too.**

It extends past Spark. The domino-distributed-computing component of the Domino Data Lab plugin, listed in the Claude marketplace, works with distributed computing frameworks in Domino including Apache Spark, Ray, and Dask clusters. Choosing between frameworks is one of its stated topics, which fits a team comparing Spark with Ray. Cluster configuration and on-demand clusters are in scope too, and for Spark users the component covers PySpark usage.